**My lead says we'd lose control of the environment unless we build a full sandbox for Claude's tool-calling code. Is the simpler local route really more limiting?**

Control isn't what separates them. Both self-hosted ways of doing programmatic tool calling, in which Claude writes code that calls your tools, give you full control over the environment. They differ in effort and risk.

Client-side direct execution, where your app runs Claude's code locally, needs minimal re-architecting, but that code is untrusted, runs outside a sandbox, and tool calls can carry code injection. Self-managed sandboxed execution runs the code in a restricted container, which makes it safe, though it is complex to build and maintain. Pick the local route only if your application can safely run arbitrary code.